Changing which workspaces an organization telemetry destination has involves the path /v1/organizations/telemetry_destinations/{destination_id}/workspaces/{workspace_id}. POST puts the workspace on the destination and gives back a `BetaTelemetryDestinationWorkspace`. DELETE takes it off and gives back a `BetaDeletedTelemetryDestinationWorkspace`. Although the destination ID appears earlier in the URL, Anthropic's TypeScript SDK wants the workspace ID as the leading argument for these two calls, while listing leads with the destination ID. The beta methods are `workspaces.add` and `workspaces.remove` under `client.beta.organization.telemetryDestinations`.

```ts
const workspaces = client.beta.organization.telemetryDestinations.workspaces;

workspaces.add(workspaceID, { ...params })    // POST
workspaces.remove(workspaceID, { ...params }) // DELETE
workspaces.list(destinationID, { ...params }) // GET
```